Maintainer status is not a requirement for leading a Model Context Protocol (MCP) working group or interest group. Serving as a Lead, or as a Facilitator in an interest group, counts toward advancement to Maintainer. One condition applies in the meantime: a Lead or Facilitator who is not a Maintainer works with a Maintainer for merge decisions.